`id`, `type` and `processed_at` are carried by every persisted event in a Claude Managed Agents session. `processed_at` is an ISO 8601 timestamp that is set when the event finishes processing. The preview events `event_start` and `event_delta` are different: they exist only on the stream, and they carry only the `id` of the event that they preview.